**Q: We rotated our Claude webhook endpoint's signing secret, expecting a grace period where the old one still works. How long is it?**

There isn't one. When a webhook endpoint's signing secret is rotated, the previous secret is invalidated immediately. The Claude Compliance API's activity feed records the rotation as `platform_webhook_endpoint_secret_updated`, so you can confirm that it took place:

```http
GET /v1/compliance/activities?activity_types[]=platform_webhook_endpoint_secret_updated
```

Three other types cover the rest of an endpoint's life: `platform_webhook_endpoint_created`, `platform_webhook_endpoint_updated` for configuration changes, and `platform_webhook_endpoint_deleted`. Secret rotation has its own type, so filter on the `_secret_updated` value when rotations are what you're after.